Months after an award, a plant controller questions a price and asks where it came from and when it arrived. One of the replies had been copied into the conversation as plain text with no date on it.

The supplier bid record in the claude-for-manufacturing plugin's supplier-bid contract tracks provenance through four required fields:

- `received_via` gives the channel: `email`, `pdf`, `spreadsheet` or `pasted`.
- `source_ref` gives the location: file name and page, sheet and row, or email subject and date.
- `received_at` is a timestamp with zone taken from the email header or the file.
- `ingested_at` is a timestamp with zone for when the record was written.

The undated reply would be marked `pasted`. When nothing dates a bid, `received_at` is null and the reason is recorded, so the controller sees an explained gap where a date would be.